**What values can `connection_status.type` have?**

*Writing a switch statement over the `GET /v1/user_profiles/{id}` response for our Claude Platform OAuth app. What are the states, and how do they match what Admins see in the Claude Console?*

The field describes the user profile's connection to your app, the one whose client ID you sent in `oauth_app_id`. In the beta it has three values:

| `connection_status.type` | Console label | Meaning |
| --- | --- | --- |
| `connected` | **Linked** | There is an active connection to your app |
| `disconnected` | **Unlinked** | The profile was linked once, and its connections have ended |
| `not_connected` | **Not linked** | The profile has never been linked to your app |

Give `disconnected` and `not_connected` separate branches if you treat former customers differently from ones who never linked.